**When a Claude Code plugin's cache entry holds links**

A marketplace plugin's cache entry usually holds a copy of the plugin's files, but in one case it holds links that lead to a directory elsewhere. That directory is the one the plugin source's command printed, and Claude Code loads it in place by way of those links. The behavior belongs to `command`-source plugins that use link mode.